The `/ai-inventory` skill in the ai-governance-legal plugin keeps its EU AI Act inventory in YAML, with each AI system's record under `systems:`. A record has sixteen fields: `id`, `name`, `owner`, `description`, `status`, `eu_nexus`, `role`, `role_basis`, `tier`, `tier_basis`, `obligations_assessed`, `obligations_note`, `next_review`, `review_trigger`, `created` and `updated`. The skill's example record begins like this:

```yaml
systems:
  - id: sys-001
    name: "Resume screening tool"
    owner: "HR / Jamie"
    description: "Filters inbound CVs against job criteria"
```